# Design note: syncing remote sessions that arrive as chat messages

**Context.** Our sync job copies transcripts from the Compliance API's retrieve remote session messages endpoint. For some products, that endpoint returns a session as the messages of the user's chat. These sessions need their own handling.

**Change detection.** A chat-form session can gain messages while its `updated_at` stays the same. The job therefore reads such sessions again periodically instead of waiting for the timestamp to move.

**What an entry represents.** Not every entry is a typed message, because one can stand for input outside the chat, such as a task or a reaction. From a voice call, the transcript contains only what was saved to the chat. Message text that the product did not show the user is left out, so we store `truncated` and `content_unavailable` with the data.

**Role is not authorship.** Tool calls can appear whether or not the user saw them. A call is an `assistant` entry with `tool_use` blocks, and it records the arguments the assistant asked for before any change by the user. The result is a `user` entry with `tool_result` blocks and a null `sent_by_user_id`. Our viewer labels those entries as tool output rather than as the user's words, and notes that they can include sensitive data and other people's messages.

**Approvals.** Permission requests and their answers are held in entries whose `role` is `control`. An `assistant` entry with `content_unavailable` true can stand for withheld calls.

**What we do not infer.** The record of calls and approvals can be incomplete. We never mark a call as executed on the strength of an `allow` or a result, since neither proves that it ran.